**Sending data to third parties from a HIPAA-ready Claude API organization**

One Claude Platform API feature lets data leave for third parties while remaining usable by HIPAA-ready API organizations. Anthropic's Business Associate Agreement (BAA) does not extend to that outbound data. Any administrator who turns the feature on takes on the job of making sure that the workforce's use meets applicable legal obligations. The feature with this available-but-uncovered status is External MCP, unlike the Batch API or Web Fetch, which HIPAA-ready API users cannot access.